`session_creation_rejected_error` appears on a run of a Claude Managed Agents (beta) scheduled deployment when the deployment runs sessions with async tools and that run's session can't use them. The run fails, but the deployment does not pause, so its cron schedule continues. If runs keep failing this way, update the deployment to turn async tools off. In Python:

```python
client.beta.deployments.update(
    deployment.id,
    async_tools={"type": "disabled"},
)
```